**Reviewer's briefing: what an earnings-preview-single report should satisfy**

The S&P Global plugin in Anthropic's financial-services repository is provided as-is, and its README asks users to always verify LLM-generated outputs. An analyst reviewing a report from its earnings-preview-single skill can test the output against the skill's own rules for numbers and for chart code.

*Numbers.* Phase 6 of the skill lists four cross-checks for Claude. Every segment's year-over-year figure needs an actual prior-year row in `segments.csv`, and without one it is marked "y/y not available". All tickers must share identical base dates for stock returns. Quotes held in `transcript-extracts.txt` must be exact copy-pastes, with no paraphrasing. Any multi-step calculation is verified by re-summing its components.

Last-twelve-months (LTM) P/E is a case for that last check. The ratio is a company's latest price divided by the sum of its most recent 4 quarterly earnings per share (EPS) values, and `peer-eps.csv` shows which 4 quarters each ticker has available. The LTM EPS total has to match those 4 values.

*Chart code.* The report's HTML template, CSS and Chart.js configuration come from `report-template.md`. Hand-written inline Chart.js is prohibited, so six figures should trace to named helpers: `createRevEpsChart` draws Figure 1, `createMarginChart` Figure 2, `createRevGrowthChart` Figure 3, `createAnnotatedPriceChart` Figure 5, `createCompPerfChart` Figure 6 and `createPEChart` Figure 7. Each call should stand alone in a `<script>` tag inside a try-catch block, which keeps one faulty chart from blocking the others:

```html
<script>
try {
  createMarginChart('chart-margins', [...], [...], [...]);
} catch(e) { console.error('Figure 2 error:', e); }
</script>
```